**One call, two results, no reply in between**

A background test run can receive a running result (work started, not finished) and later a final result, with no response from Claude stored between the two. In that case an async tool loop on the Claude Messages API keeps a single `user` message and lets the final result overwrite the running one there. Had a response from Claude been stored after the running result, the final result would open a new `user` message. Anthropic's Python example applies both branches in a helper named `add_results`:

```python
def add_results(results: list[ToolResultBlockParam]) -> None:
    if last_results:
        messages.pop()
    for result in results:
        last_results[result["tool_use_id"]] = result
    messages.append({"role": "user", "content": list(last_results.values())})
```

`last_results` holds the results that no stored response has followed.